Once Claude calls a tool, that tool has to be executed, requests and responses have to keep flowing, and the conversation state has to stay current. Type safety and validation are also wanted around the tools. All four responsibilities (execution, the request/response cycle, conversation state, and type safety with validation) can be covered automatically by one component of Anthropic's SDKs, the tool runner, which is currently a beta feature.